An instructional coach plans to sit in on a geography lesson and take notes on individual students, and the teacher wants to know where the recommended documents can be found. Anthropic's `k12-lesson-plan-creation` skill, published in anthropics/k12-teacher-skills, covers both needs for social studies. Its `observation_template` document follows the layout in `references/math.md`, with these `fill_table` headers:

```
[Student, Evidence of thinking, Instructional move]
```

The coach gets one column for the student, one for the evidence of that student's thinking, and one for the instructional move. Alongside the documents, the skill also tells Claude to note two things briefly: which source collection or collections likely have the recommended sources, and any coherence flag about assumed prior knowledge, meaning what the lesson takes students to know already. The teacher can check that flag against what her class has covered.